A schema migration has to complete before an upgraded self-hosted Claude Managed Agents server starts on Kubernetes, and two precautions help it get there. The migration can be blocked by a query or a transaction that has been running for a long time, so confirm that none exists by looking at `pg_stat_activity` beforehand. Helm also has to keep waiting while the migration runs, so for a database bigger than a few gigabytes, give the server chart's `helm upgrade` command the `--timeout 30m` flag.